Someone who installed the x64 version of Claude on a Windows on Arm computer could later find the Arm version in its place. The switch happened at the app's next update, and it applied starting with Claude Desktop 18.35363.0, the build that many computers received first. It was reported among the general changes for Claude Desktop v18.35363.2 on 2026-12-04.